**Getting a specific tool call on a model that rejects forcing**

Claude Sonnet 5.6 is among the models that return a 400 error when `tool_choice` has type `tool` or `any`. To steer such a model toward `get_weather` through the Messages API, keep `tool_choice` on `auto` and put the instruction into the prompt:

```text
What's the weather like in London? Use the get_weather tool in your response.
```

That text belongs in a `user` message. Because a direct answer remains possible, code should look through the response content for a block whose `type` is `tool_use` before assuming that the call was made.